**Q: Our script sends `anthropic-beta: ce-plugins-2026-09-01` when it lists plugin marketplaces, and I assumed that was mandatory. Can I drop it?**

You can. The Claude API's List Plugin Marketplaces endpoint accepts `anthropic-beta: ce-plugins-2026-09-01` but doesn't require it. One condition applies: a request without the beta header must send `anthropic-version`. This call takes that route, with the version header and no beta header:

```bash
curl https://api.anthropic.com/v1/organizations/plugin_marketplaces \
    -H 'anthropic-version: 2026-10-21' \
    -H "Authorization: Bearer $ANTHROPIC_API_KEY"
```

Before removing the beta header from your script, check that `anthropic-version` is being sent. With or without the beta header, the Plugins API serves Claude Enterprise organizations only, and excludes Claude Platform (Claude Console) organizations and organizations with HIPAA readiness enabled.